Plan mode (`permission_mode="plan"`) in the Claude Agent SDK for Python does not deliver the agent's plan through one fixed channel. The plan may arrive as direct text in the message stream, which is the ideal case. It may be saved with the Write tool to `~/.claude/plans/`, Claude's internal plan system. It may also be saved with the Write tool to a custom path. Robust capture code handles all three.